**So if Claude double-checks an oncall chart, the note saying so belongs in the Slack message rather than on the image?**

That's right. The claude-tag-oncall plugin's charts reference has Claude run an adversarial re-derivation before a chart uploads, which means re-deriving things like the headline numbers and the breakdown's sum from the raw rows instead of from the chart. Claude is told to state that this pass ran in the message, where the format of the skill in use has room for it. The statement never goes on the chart itself.